Every Monday morning, a freelance data analyst named Tomás types an update command in Claude Code to pull the latest plugins from his client's catalog. A sticky note on his monitor reminds him, and he would like to throw it away.

Background auto-update replaces that habit. It is Claude Code's unattended refresh of plugin marketplaces and installed plugins after a session starts, and it begins switched off for a marketplace like his client's. Tomás can enable it himself in three steps inside a Claude Code session:

1. Run `/plugin` and go to **Marketplaces**.
2. Select the client's marketplace.
3. Turn on auto-update.

From then on, he receives a new copy of a plugin whenever its computed version changes. If the client's repository is private, the background check never prompts, so his git credentials must already be stored on the machine.